A vice president is training new hires and wants to give them a repeatable order of work for the nameless one-page summary that goes to potential buyers at the start of a sale. Past drafts have arrived with the formatting done but the client's identity still guessable.

The teaser skill in the Investment Banking plugin of Anthropic's anthropics/financial-services GitHub repository lays out four steps. Step 1 gathers inputs, such as the company description, financial metrics and target buyers. Step 2 builds the teaser structure on one professionally formatted page. Step 3 is an anonymization check, which makes sure the page doesn't inadvertently identify the company. Step 4 produces the output files. Because the check is its own step, placed after drafting and before output, the finished text is reviewed for identifying details before any file is generated.